**Our Node service has custom tools on a Claude Managed Agents session. Is there something in the SDK that acts as the worker for those calls?**

Yes. The TypeScript SDK's beta namespace includes a session tool runner. You give it the session ID and your tool implementations, and it executes the custom tool calls that are allowed, sends each result back to the session, and reconnects without your help.

```typescript
const runner = client.beta.sessions.events.toolRunner(session.id, { tools: [runTests], maxIdleMs: 0 });
```

Here `runTests` is a tool you built with the SDK's `betaZodTool` helper, and `maxIdleMs: 0` means no idle timeout. Install the latest `@anthropic-ai/sdk` before relying on it, because an older runner can execute a call that was denied. You still need your own event loop beside it for messages and confirmations.